A plumber returns after three busy weeks and cannot remember what went out on his accounts or when he runs out of posts.

The social-content-engine skill in Anthropic's Small Business plugin tells Claude to open the existing content calendar first on every run and show three things before proposing anything new: what has been published since the last run, what is still scheduled, and the date where the gap with nothing drafted begins. The skill's example looks like this:

```
Published since last run:   6 posts (Jun 2 – Jun 24)
Still scheduled:            4 posts (through Jul 6)
Gap starting:               Jul 7 — nothing drafted
```

The third line is the one the skill ties to its own success: it says owners judge it on whether the gap is shrinking.